Which method a Ruby program calls decides whether it can name a Claude API beta at all. Ordinary requests use `client.messages.create`, while a request that lists beta names has to start with `client.beta`. The reason is a restriction in the Anthropic Ruby SDK on the argument that carries those names, `betas:`, which is valid on `client.beta` methods only. Even a single beta name is wrapped in an array.

```ruby
client.beta.messages.create(
  model: :"claude-opus-5-6",
  max_tokens: 16000,
  messages: [{ role: "user", content: "Plan the migration" }],
  betas: ["task-budgets-2026-03-13"]
)
```